**Installing Claude Code in the terminal**

Claude Code has four terminal install commands, one each for macOS/Linux, Windows PowerShell, Homebrew and WinGet:

```
# macOS/Linux
curl -fsSL https://claude.ai/install.sh | bash

# Windows PowerShell
irm https://claude.ai/install.ps1 | iex

# Homebrew
brew install --cask claude-code

# WinGet
winget install Anthropic.ClaudeCode
```

Pick the one that matches your platform or package manager. Once installation finishes, start the coding agent by running `claude` from any repo.